**Borrowing checks from a neighbouring folder**

Ingrid maintains a library and, beside it, a companion command-line tool in `../cli`. Each has its own `verify` instructions. She wants Claude Code to work across both and needs to know how to reach the tool's checks.

She starts the session with the tool as an added directory outside the project:

```bash
claude --add-dir ../cli
```

In Claude Code v2.1.309 or later, a skill in an added directory's `.claude/skills/` gets a prefix when its directory name clashes with an enterprise, personal or project skill, or with one in a directory added earlier. The prefix is the added directory's folder name. Because her project already has a `verify` skill, `../cli/.claude/skills/verify/SKILL.md` becomes `/cli:verify`.

Ingrid types `/cli:verify` for the tool's checks. On an older Claude Code version she has to update before relying on this name.